**Q: What does one per-message verdict look like in a review case response?**

Each entry in the `verdicts` array of the Claude API's beta Respond to Review Case endpoint (`POST /v1/compliance/review/cases/{case_id}/respond`) has up to three fields. `determination` is your conclusion on that message, either `violation` or `no_violation`. `item_id` is the `item_id` of one of the case's `transcripts`. `policy_category` is the category that the message violated, chosen from the values that `policy_categories` accepts. It is optional with `violation`, and you leave it out with `no_violation`.

```json
{
  "determination": "violation",
  "policy_categories": ["cyber"],
  "verdicts": [
    {
      "determination": "violation",
      "item_id": "item_id",
      "policy_category": "cyber"
    }
  ]
}
```

Replace the `"item_id"` value with a real one from the case.